**We're several releases behind on `@zoom/rivet`. My instinct is to read every changelog entry between our version and the target, not just the latest one. Is that the recommended approach?**

It is. The Rivet SDK preflight runbook in the partner-built Zoom plugin, part of Anthropic's `anthropics/knowledge-work-plugins` repository, says to review the changelog version by version from the current deployment to the target.

It gives two further instructions for upgrades. Revalidate all module constructors and options on each upgrade, and keep compatibility shims when module or type names change. A shim here is a small layer that lets code written for an old name keep working after a rename.